The Messages API, Anthropic's interface for direct prompting access to Claude, is ZDR (zero data retention) eligible. The eligibility covers standard API calls for generating Claude responses. It comes with one qualification: restrictions apply to the models designated as Covered Models, so the status is not unconditional across every model.